**Design and Slides: general availability**

Design and Slides moved from beta to generally available for third-party (3P) deployments in Claude Desktop v19.28495.1 (2026-12-15). General availability did not switch them on. They stay off until an administrator turns on `artifactsEnabled` together with `artifactsDesignEnabled`, `artifactsSlidesEnabled`, or both. Turning on only one of those last two keys, without `artifactsEnabled`, doesn't meet the requirement.